# Runbook: Closing Out a Managed Agents Job and Collecting Its Files (C#)

Use these steps when a C# batch worker picks up a Claude Managed Agents session (beta) after a restart and needs the report that the agent wrote.

**Step 1: Confirm that the turn is over.** Open a new stream, then read the session's status and event history. The worker stops listening if the session is `terminated`. It also stops if the most recent status event is an idle other than `requires_action` and no `user.message` or `user.define_outcome` follows it. In both cases the stream has nothing to send that would end a reading loop.

**Step 2: List the outputs.** Files that the agent wrote to `/mnt/session/outputs/` are listed by scoping the call to the session. `ScopeID` requires the `Betas` value shown.

```csharp
var files = await client.Beta.Files.List(new() { ScopeID = session.ID, Betas = ["managed-agents-2026-04-01"] });
```

**Step 3: Download what is downloadable.** Name each local copy after `file.ID`. The value of `file.Filename` was chosen by the agent or the uploader, so it is printed and not used as a path.

```csharp
var outDir = Directory.CreateDirectory(Path.Combine("session_files", session.ID));
await foreach (var file in files.Paginate())
{
    if (file.Downloadable != true) continue;
    using var download = await client.Files.Download(file.ID);
    await using var target = File.Create(Path.Combine(outDir.FullName, file.ID));
    await (await download.ReadAsStream()).CopyToAsync(target);
    Console.WriteLine($"{file.ID} {file.Filename}");
}
```

**Step 4: Check for gaps.** A listing taken right after the session goes idle may be incomplete, because files can need a few seconds to appear. If the report is absent, wait briefly and repeat from step 2.